# How to reuse one image across many Claude API requests with the Files API

Use this method when an image has no public URL and is either large or needed in many requests. The alternative for such an image is base64, the file encoded as text inside the request, and base64 repeats the whole file every time you send it. The Files API avoids that by storing the image once. The steps below use Python, with `client` as your API client.

**Step 1: upload the image.** Open it in `"rb"` mode and pass the file name, the open file and the image's format:

```python
with open("vision-example.jpg", "rb") as f:
    uploaded = client.files.upload(
        file=("vision-example.jpg", f, "image/jpeg"),
    )
```

**Step 2: keep the file ID.** The Files API returns a short string that names the stored image, available as `uploaded.id`. One upload is enough, so this ID serves the later requests too.

**Step 3: refer to the ID in an image block.** An image block is a content block with `type` set to `"image"`. Inside its `source`, set `type` to `"file"` and give the ID as `file_id`:

```python
content = [
    {
        "type": "image",
        "source": {"type": "file", "file_id": uploaded.id},
    },
    {"type": "text", "text": "How many birds are in this picture?"},
]
```

**Step 4: ask further questions.** Build each new request with the same image block and a different text block. Each one carries the short ID in place of the image data.

The same reasoning covers PDFs. An 80-page contract kept on your own server and queried many times is better uploaded once and sent by file ID than encoded as base64 for each question.